**Q: Tool turned out to be unsafe. Running Claude conversations have frozen `tools`. Wait for them to end?**

Don't wait. A tool removed for safety should reach running conversations as well as new ones, and the same goes for an instruction changed for safety. The usual advice for preserved thinking on the Claude API is to keep `system` and `tools` as last sent, because the prefix check invalidates replayed `thinking` blocks when the history before them changes. You can follow that advice and still deliver the change by appending it. For the tool, append a `tool_removal` block. For the instruction, append a system message. Both add to the end of the conversation and leave what was already sent untouched.